The setup guide for a restaurant menu-writing tool was drafted on the first-party Claude API, and it says to choose a workspace-wide processing location once in the console. A developer deploying the tool on Claude Models on Google Cloud (Anthropic managed) gets stuck at that step.

On this platform the step doesn't apply. The workspace's inference geo settings, which govern where model inference runs, aren't configurable. Workspace geo, which governs where data is stored at rest and where endpoint processing occurs, isn't configurable either: every workspace uses `"us"`, and the **Workspace geo** field doesn't appear in the Claude Console.

Data residency is still available here through the Messages API, the only API listed for it on this platform. The developer replaces the console step with a field on each `POST /v1/messages` request:

```json
"inference_geo": "us"
```

Managed Agents isn't listed for data residency on this platform.